**Everything worked this morning after I exported my Claude key. Opened a new terminal after lunch and the variable is empty. What happened?**

The command you ran covers only the shell session it was typed in:

```bash
export ANTHROPIC_API_KEY="sk-ant-..."
```

It puts your Developer API key, the secret for calling the Claude API, in the `ANTHROPIC_API_KEY` environment variable for the current session, and a new terminal is a new session. Run it again there with your full key. Setting the variable for every new shell, or setting it on Windows, is a separate procedure, described under "API key" on the CLI authentication options page of the Claude Platform docs.